An app showing live captions with the Zoom Video SDK for Web receives two kinds of text: interim results that keep changing and final transcriptions. The Zoom plugin's guide, kept in Anthropic's knowledge-work-plugins repository, updates interim text in place and displays final text permanently. What tells them apart is one field on each caption message, `done`, which is `false` while the text is interim and `true` once it is final.

```javascript
client.on('caption-message', (payload) => {
  const {
    text, // Transcribed text
    done, // true = final, false = interim
  } = payload;
});
```